Preserved thinking adds a consequence to two mistakes in handling the `compaction` block, the signed summary from the Claude API's on-demand compaction beta (`compact-2026-09-04`). On models with preserved thinking, a request that leaves the block out invalidates the thinking produced since the block was swapped into the history. It also invalidates earlier thinking, unless the full history is resent. A request that leaves summarized messages in invalidates the thinking already in those messages and the thinking after them.